Users and Claude can open web pages and work with them inside Claude Desktop on third-party (3P) deployments once the built-in browser is allowed. Sign-ins to sites remain on the device until they are cleared. For each public site opened or framed there, the app compares the address, minus its query, with Anthropic's site safety list at `releases.claude.com`. The browser is allowed through the boolean key `builtinBrowserEnabled`, which dates from version 2.2553.0, defaults to false, and is set automatically in the Admin Console.